Defining a color or spacing value once and referring to it by name lets many CSS rules share it. A dashboard header, for example, can take its background, text color, corner radius and margin from variables:

```css
.dashboard-header {
    background: var(--bg-header);
    color: var(--text-on-dark);
    border-radius: var(--radius);
    margin-bottom: var(--gap);
}
```

Each `var(--name)` call points to a CSS custom property set on `:root`, where the values are sorted into backgrounds, text colors, data accents, status colors and spacing. This is how the build-dashboard skill (`/build-dashboard`) of Anthropic's Data Analyst plugin, kept in anthropics/knowledge-work-plugins on GitHub, organizes its dashboard styling.